Agent identity, the feature that gives agents signed tokens on a self-hosted Claude Managed Agents server, has no dedicated setting that enables it. Any one of its settings turns it on, including optional ones such as `agent_identity.token_lifetime` or `agent_identity.jwks_uri`. With the feature active, the server needs `agent_identity.issuer`, the `https://` URL that tokens carry in their `iss` claim. It also needs exactly one location for the signing key: `key_file`, `key_secret`, or `kms_key`.